**Q: For a "Keep-alive timeout" close on a Zoom RTMS bot, is raising `keepalive_timeout_ms` the fix whatever the cause?**

No, the setting to raise depends on the cause. The RTMS Bot guide in the partner-built Zoom plugin pairs two causes with two different settings. If the problem is network congestion, increase `keepalive_timeout_ms`. If the server is overloaded, increase `keepalive_interval_ms`.

Both apply when a bot's connection closes with the message "Keep-alive timeout". An RTMS (Real-Time Media Streams) bot sends keep-alive pings after it connects to the media WebSocket and subscribes to streams. The guide lists two further checks for this error as well: the correctness of the ping/pong implementation, and a firewall or proxy blocking WebSocket pings.